A model that grades answers could confuse the document under review with the answer it is checking or with the rules it should apply. Claude Academy's example eval for the fictional consultancy Meridian lowers that chance by separating the three parts in the prompt of its LLM judge, the second model that grades free-text answers. The project report gets one set of tags, the tested model's answer gets another, and the rubric of grading rules gets a third. The separators used for this are XML tags.